**Q: How do I pass CLI flags like the allowed tools list to the Claude Code Base Action? What if I need several?**

Use the `claude_args` input, which hands arguments to the Claude CLI. The README examples for `anthropics/claude-code-base-action` set the allowed tools in a single line:

```yaml
claude_args: '--allowedTools "Bash(git:*),Read,Glob,Grep"'
```

When you need more than one flag, the examples switch to a multi-line YAML block, opened with `claude_args: |`, and list one flag per line:

```yaml
claude_args: |
  --allowedTools "Bash(git:*),Read,Glob,Grep"
  --max-turns 5
```

Both forms go under the step's `with:` key, next to the prompt and the credential. The second example adds `--max-turns 5`, which limits the number of conversation turns.